Responsibility for actually emailing outside counsel stays with the lawyer in Anthropic's litigation-legal plugin, found in the claude-for-legal GitHub repository. Weekly status requests are written up for each matter, but counsel must read every one and send it. Even a draft created in Gmail waits in the Drafts folder for that review. This drafts-only limit is a stated boundary of the `/oc-status` skill.